**`write:project_tags` is not write-only in practice**

`write:project_tags`, a scope for Claude Admin API keys used with the beta project tags feature, does not keep a project's tags secret from the key that holds it. Each request that sets or removes tags on a project comes back with every tag the project has, not just the ones named in the request. A key limited to this single scope therefore still sees a project's tags each time it calls Update Project Tags:

```
POST https://api.anthropic.com/v1/organizations/apps/projects/{claude_project_id}/tags
```